**`claude-haiku-5-5`, `claude-sonnet-5-6` and `claude-opus-5-6` as judges**

| Judge model | Role in an eval |
|---|---|
| `claude-haiku-5-5` | Cheap and fast enough to run on every PR |
| `claude-sonnet-5-6` | A balanced middle |
| `claude-opus-5-6` | Worth the cost when criteria are nuanced enough that a weaker judge would miss the point |

The judge is the model that grades a Claude app's outputs, and this choice applies to both pointwise and pairwise grading. Whichever is selected, avoid having the exact model under test serve as its own judge.